**Launch checklist for an app that signs people in with Claude**

Work through these items before announcing Claude as a login option in a connector, app or website.

1. **Accept the beta status.** Signing in with Claude is prerelease software, classed as a Beta Service. Your agreement with Anthropic, such as the Commercial Terms of Service, governs it together with the Service Specific Terms. Plan for endpoints, parameters and behavior that may change, and weigh the warning that it might not be suitable for production use.

2. **Confirm the organization.** The build depends on a Claude Console organization on the first-party Claude API, which is served at `api.anthropic.com`.

3. **Leave testing.** A newly registered OAuth app is in testing, and nobody except its test users can sign in. A successful rehearsal with those accounts therefore doesn't mean that the public can get in. Opening the app to any Claude user takes two steps: you publish it, and Anthropic reviews it.

4. **Request the connector dialog box.** If you have a connector, people who add it from its listing or from a suggestion in a chat can be offered **Continue with Claude**. After they choose it, your connector's authorization server (the component that handles the connector's login) signs them in with Claude and creates their account, and they land back in Claude with the connector connected. This dialog box is off for your listing until you ask Anthropic to turn it on.

5. **Provide a second login method.** Some members of Claude Enterprise organizations can't sign in with Claude. That includes people who created their account this way at an earlier time, so every account needs another way in.